**Pointing Agent SDK transcripts at an S3 bucket**

To send session transcripts from the Claude Agent SDK for TypeScript to S3, three things are needed: the bucket name, a key prefix, and an AWS client created with `S3Client` from `@aws-sdk/client-s3`. For a bucket called `my-claude-sessions` in `us-east-1` with the prefix `transcripts`, those values become the `bucket`, `client` and `prefix` fields of the reference adapter `S3SessionStore`:

```typescript
const store = new S3SessionStore({
  bucket: 'my-claude-sessions',
  prefix: 'transcripts',
  client: new S3Client({ region: 'us-east-1' }),
})
```

The call `query({ prompt, options: { sessionStore: store } })` then uses it. This adapter is an example to copy, with no npm release and no production maintenance.